`AgentCreateParams.builder()` defines a Claude Managed Agents agent in the Java SDK's beta API. The class belongs to the package `com.anthropic.models.beta.agents`. Its builder accepts a name through `.name(...)`, a model through `.model(...)`, a system prompt through `.system(...)` and tools through `.addTool(...)`, and `.build()` completes it. The model ID is wrapped with `BetaManagedAgentsModel.of(...)`.

```java
import com.anthropic.models.beta.agents.AgentCreateParams;
import com.anthropic.models.beta.agents.BetaManagedAgentsModel;

// toolset is a built BetaManagedAgentsAgentToolset20260401Params
var params = AgentCreateParams.builder()
    .name("Coding Assistant")
    .model(BetaManagedAgentsModel.of("claude-opus-5-6"))
    .system("You are a helpful coding assistant.")
    .addTool(toolset)
    .build();
```